**None of my requests include a `thinking` field. After moving to Claude Sonnet 5, does that still mean no thinking?**

No, the default changed. When Claude Sonnet 5 (`claude-sonnet-5`) was released on June 30, 2026, adaptive thinking became on by default, so you no longer had to opt in to get it on that model.

The older manual approach went away in the same release. Manual extended thinking, written as `thinking: {type: "enabled", budget_tokens: N}`, had been deprecated on Claude Sonnet 4.6. Claude Sonnet 5 took the next step and removed it entirely, and sending it to `claude-sonnet-5` returned a 400 error. If some other code path of yours still sets `budget_tokens` that way, take it out as part of the migration.